**Worked example: letting a Claude Managed Agents agent query Linear without holding the key (TypeScript)**

Goal: the agent should run GraphQL queries against Linear while the Linear key stays on your machine. The work splits between the agent's definition and your orchestrator, the process that reads the session's SSE event stream.

On the agent, declare a custom tool. It has a type, a name and an input schema, and carries no credentials.

```ts
tools: [{ type: 'custom', name: 'linear_graphql', input_schema: { /* query, vars */ } }]
```

In the orchestrator, `stream` comes from `client.beta.sessions.events.stream(session.id)` and `linear` is your own client, authenticated with the host's key.

```ts
for await (const event of stream) {
  if (event.type === 'agent.custom_tool_use' && event.name === 'linear_graphql' && event.evaluated_permission === 'allow') {
    const result = await linear.request(event.input.query, event.input.vars)
    await client.beta.sessions.events.send(session.id, {
      events: [{
        type: 'user.custom_tool_result',
        custom_tool_use_id: event.id,
        content: [{ type: 'text', text: JSON.stringify(result) }],
      }],
    })
  }
}
```

Three conditions gate the call. The event type picks out custom tool requests, the name picks out this tool, and `evaluated_permission` must equal `'allow'`. Events marked `'ask'` or `'deny'` call for separate handling and do not enter this branch. Arguments are read from `event.input`, and the reply points back to the request by setting `custom_tool_use_id` to `event.id`.

No public endpoint is created. The request comes in over the stream your orchestrator already holds open with your Anthropic API key, and the result leaves through `events.send()` under that same key. The orchestrator acts purely as a client, with nothing unauthenticated listening.